"I have the plugin installed. What do I run, and what do I end up with?" asks a systems administrator at a shipping company who has been told to connect the spreadsheet assistant to the company's own cloud.

He runs the setup wizard of the `claude-for-msft-365-install` plugin, from Anthropic's anthropics/financial-services repository:

```
/claude-for-msft-365-install:setup
```

The command has Claude walk an enterprise admin through configuring the Claude Office add-in to call the organization's cloud instead of Anthropic's API. It covers three jobs: provisioning Vertex AI, Bedrock, Azure AI Foundry or an LLM gateway, getting admin consent, and generating one or more manifests. The output is a customized `manifest.xml`, the add-in's manifest file. The admin deploys that file through the M365 Admin Center.